**Which Claude models can use Agent Skills through the API?**

*Do I need the newest Opus for Skills, or will an older or smaller model do?*

The newest Opus is not required. Agent Skills, which run through the code execution tool in the Messages API, are supported on these models:

- Fable: `claude-fable-5-2`, `claude-fable-5-1`, `claude-fable-5`
- Mythos: `claude-mythos-5-2`, `claude-mythos-5-1`, `claude-mythos-5`, `claude-mythos-preview`
- Opus: `claude-opus-5-6`, `claude-opus-5-5`, `claude-opus-5`, `claude-opus-4-8`, `claude-opus-4-7`, `claude-opus-4-6`, `claude-opus-4-5-20251101`
- Sonnet: `claude-sonnet-5-6`, `claude-sonnet-5-5`, `claude-sonnet-5`, `claude-sonnet-4-6`
- Haiku: `claude-haiku-5-5`, `claude-haiku-4-5-20251001`

Whichever of these you pick, the request needs the code execution tool in its `tools` array and the Skills listed in `container`.